**Which organizations does Anthropic expect to cope best with AI-accelerated attacks?**

Anthropic's forecast, in its May 27, 2026 article "Zero Trust for AI agents," names two traits. The organizations best positioned will be the ones whose fundamentals are strong enough that AI-assisted scanning finds fewer bugs in the first place. They will also be the ones whose agent deployments are "architected for breach from day one." That second trait echoes the Zero Trust principle the article builds on: trust nothing, verify everything, and assume breach has already occurred.